An organization on a Claude Enterprise plan might want everyone to have web search and memory while only engineers get Cowork and Claude Code. Two custom roles accomplish this. "Standard Access" holds the common pair and goes to an "All Users" group, and "Developer" holds the other two and goes to an "Engineering" group. An engineer in both groups, with their role set to "Custom," receives all four. This pattern of a base role plus extra roles for specific capabilities or admin permissions is the layered approach that additive permissions were designed to enable.